Before writing code for support chat on the Claude API, sit down with the people who run support and decide in numbers what a good result looks like. Some of those numbers judge Claude's handling of each task, for example whether product information is correct. Others judge the effect on the business, for example how many inquiries get resolved with no human agent involved. Measurable goals of both kinds are the project's success criteria, and the detailed evaluations written with the support team test the chatbot against them.